The assistant inside a film crew's production planner can book locations, check actor availability and reserve equipment, and each ability comes with a long description that travels with every request. Its developer, hoping to stop reprocessing the list, is about to tag all twenty entries one by one.

Prompt caching in the Claude Messages API needs only one tag. It lets the API resume from a prefix, meaning an opening stretch of the prompt that was already processed. Adding `"cache_control": {"type": "ephemeral"}` to the final entry of the `tools` array caches that tool and every tool defined before it as a single prefix.

The response's `usage` block confirms the result. On the first call, the tool-definition tokens are counted in `cache_creation_input_tokens`. On later calls within the cache lifetime, which is 5 minutes by default, the same tokens appear under `cache_read_input_tokens`.